# How to get a 1-hour prompt cache for a Python agent on Amazon Bedrock

The Claude Agent SDK caches repeated prompt content automatically, so no setup is needed to turn prompt caching on. What can be changed is the TTL, the time a cache entry stays valid.

**When to change it.** Cache entries for your own turns last 5 minutes by default on Amazon Bedrock. The same default applies with API key authentication, Google Cloud's Agent Platform, Microsoft Foundry and Claude Platform on AWS. Consider an agent that starts a short session every 20 minutes with the same system prompt and context. The cache has expired each time, so every session pays full input price.

**Steps**

1. Confirm that working AWS credentials for Amazon Bedrock are available. Setting `CLAUDE_CODE_USE_BEDROCK` depends on them, and the query fails without them.
2. Set `ENABLE_PROMPT_CACHING_1H` to request a 1-hour TTL on cache writes. Export it in the shell or container environment, or pass it through `options.env`.
3. Pass the options to `query()`.

```python
from claude_agent_sdk import ClaudeAgentOptions, query
import asyncio


async def main():
    options = ClaudeAgentOptions(
        env={
            "CLAUDE_CODE_USE_BEDROCK": "1",
            "ENABLE_PROMPT_CACHING_1H": "1",
        },
    )

    async for message in query(prompt="Summarize this project", options=options):
        print(message)


asyncio.run(main())
```

**What it costs.** A cache write with a 1-hour TTL is billed at a higher rate than a 5-minute write. The setting exchanges more expensive writes for more cache reads.

**What it covers.** The variable asks for the longer TTL on every request, both in the main conversation and outside it, as with subagents.